A 90.7% shorter wait for the first token (20.87 seconds down to 1.94, or 18.93 seconds faster) and a 70.4% shorter full response (28.32 seconds down to 8.40, or 19.92 seconds faster) were recorded in an Anthropic demo dated May 15, 2025. The context was SQLite's `btree.h` and `btree.c`, about 150k tokens, and the recipe's model constant is `claude-sonnet-5-5`. The slower figures came from standard prompt caching on the Claude API. The faster ones, timed from the end of a cache warm-up run during simulated typing, came from the Claude Cookbook's speculative prompt caching pattern.